A weekend sailor asks a passage-planning chatbot whether to leave on the morning tide, then faces several quiet seconds while Claude reasons. The developer of this Claude API chat app would like the sailor to read along with the reasoning during that pause.

For a chat UI, the matching option is a readable thinking summary, selected with the `display` field on the thinking configuration, the field that decides what streams while the model thinks.

Whether the summary covers the pause depends on the model. On some models it is delivered only when thinking ends, so the silence lasts as long as before. The developer therefore checks Claude's thinking documentation for her model and measures the time until the sailor first sees anything. If the summary comes late, the app can fill the gap from its own side.